**Worked Example: Starting a Semantic Search Project with the Pinecone Plugin**

Suppose a developer wants to add semantic search, meaning search by meaning and not only by matching words, to a Python application. The Pinecone plugin for Claude Code targets this kind of work. Its listing says it is for developers building semantic search, RAG (retrieval-augmented generation) applications and recommendation systems.

*Step one: set up the project.* In Claude Code, the developer types the plugin's quickstart slash command:

```
/pinecone:quickstart
```

The command initializes Python projects and generates AGENTS.md files. It also leads the developer through a tutorial in Python.

*Step two: explore an index.* Once there is a Pinecone index with data in it, the developer wants to see what a search returns. The slash command for that is:

```
/pinecone:query
```

The search is interactive. The developer specifies the name of the index and a namespace. A reranker, which reorders search results, can be specified as well, but it is optional.

*Step three: compare.* Because the reranker is optional, the developer can run `/pinecone:query` once without it and once with it, using the same index name and namespace, and look at both sets of results.